**Worked example: Dana's first morning on a TypeScript service**

Dana has joined a team whose TypeScript service calls Claude Models on Google Cloud (Anthropic managed), the Claude API run by Anthropic and reached through a Google Cloud project. The project already has an active subscription and an Anthropic organization with completed setup. Four prerequisites remain: the gcloud CLI (needed for local development), the `roles/claude.user` role on the project, Application Default Credentials for her identity, and the project and workspace IDs.

With gcloud installed, she checks which project it is using:

```bash
gcloud config get-value project
```

Granting the role takes permission to change the project's IAM policy. Dana has that permission, so she runs the grant with her own project ID and Google account address in place of the placeholders:

```bash
gcloud projects add-iam-policy-binding my-project-id \
  --member="user:you@example.com" \
  --role="roles/claude.user"
```

The workspace ID is listed in the Claude Console under **Settings > Workspaces**. Dana can't open the Claude Console, because among the three predefined roles only `roles/claude.admin` allows it. She asks a teammate who can, and receives a value beginning with `wrkspc_`. She exports both IDs so that the SDK client picks them up:

```bash
export ANTHROPIC_GOOGLE_CLOUD_PROJECT="my-project-id"
export ANTHROPIC_GOOGLE_CLOUD_WORKSPACE_ID="wrkspc_01AbCdEf23GhIj"
```

Once Application Default Credentials exist for her account, she installs the package:

```bash
npm install @anthropic-ai/google-cloud-sdk
```

Her Python colleagues use `pip install -U "anthropic[google_cloud]"` instead. Both packages provide `AnthropicGoogleCloud`, a client that is in beta. Dana doesn't assemble a URL by hand: the client resolves her Google credentials and builds the base URL from the project, location and workspace ID.